**Mixed client and server tool turns: leave the text out**

Trailing text after tool results is valid in the Claude API when Claude's turn calls only client tools, but a turn that also has a pending server tool call is different. If that server call has no result block yet, any text following your results cuts the turn short, and for a server tool that Claude called directly the outcome is a 400 error that identifies the unresolved tool. The reply in this situation consists purely of `tool_result` blocks.

```json
{
  "role": "user",
  "content": [
    { "type": "tool_result", "tool_use_id": "toolu_01", "content": "15 degrees" }
  ]
}
```